How long may a Model Context Protocol (MCP) server name be, and which characters are refused? On Claude Opus 5.6 and Claude Sonnet 5.6, the message of the rejection itself gives the limits. Those two models have an extra check in the Claude Messages API's beta MCP connector: a name that is empty, too long, or includes an unsupported character produces a 400 response. Names inside `mcp_tool_use` blocks (Claude's MCP tool calls) that a client sends back are checked too. The error code to look for is `mcp_server_name_invalid`.